A developer whose Claude API calls are slow because each one rereads a long prompt has two steps to take, in order. The first is to put unchanging content at the front and cache it, keeping every dynamic value below the breakpoint that ends the cached part, since dynamic content above it produces a cold read. The second is to cut input tokens by trimming or deferring material the task never uses. The feature behind step one is prompt caching. With short prompts it may save much money while producing no visible change in the wait.